Ultracode, the Claude Code setting that lets Claude decide when to run dynamic workflows (scripts orchestrating many subagents), can turn one request into several workflows in sequence, such as one to understand the code, one to make the change, and one to verify it. It applies to every task in the session, so each request consumes more tokens and more time than it would without a workflow. On a subscription plan those tokens count against usage limits, and a session or weekly limit arrives sooner. Run `/effort ultracode off` when returning to routine work.